For a first-person account from inside Anthropic of how to find the gaps in one's own instructions when coding with Claude Fable 5, there is an article published on July 6, 2026. It covers techniques such as implementation plans, implementation notes, pitch documents and quizzes. Thariq Shihipar, who works at Anthropic as a member of technical staff, wrote it under the title "A field guide to Claude Fable 5: Finding your unknowns."